**We launch Claude Code through our own script called `mytool`. When people quit, it tells them to run `claude --resume ...`, which skips our script entirely. Can I change that message?**

Set `CLAUDE_CODE_RESUME_HINT_COMMAND` inside the wrapper script, using the name people type to run it:

```bash
export CLAUDE_CODE_RESUME_HINT_COMMAND="mytool"
claude "$@"
```

When a local session exits, it then shows `mytool --resume <session-id>` rather than `claude --resume <session-id>`.

Three conditions apply. The name has to match the pattern `^\w[\w-]*$`, or Claude Code ignores it; a value containing a space or a slash doesn't match. The variable has no effect in a settings file's `env` block. And you need Claude Code v2.1.323 or later.